No message from Anthropic appears if an administrator on Claude Platform speeds up a bucket retirement by deleting objects ahead of schedule, yet data is lost. The safe point, in the Enterprise Frontier Safeguards (EFS) beta, comes a few days after the retention period runs out for the final data written to the customer-owned Amazon S3 bucket. Most of the material has gone on its own by that time. This wait applies to the `slab/` and `media/` prefixes, which need to be empty before the storage destination is deleted.